**Validating an MCP OAuth credential from sandbox code fails. Is the credential bad?**

My script runs in a Claude Managed Agents cloud sandbox with `limited` networking and asks the Claude API to validate a vault credential of type `mcp_oauth`. Result: 400.

**Answer:** Read the start of the message before blaming the credential. In Claude Managed Agents (beta), a request from a `limited` sandbox that validates an `mcp_oauth` vault credential fails with status 400 and a message that begins:

```
Requests sent from a sandbox with restricted network access are not allowed to validate a credential.
```

That text points to where the request came from. Run the validation from outside the sandbox. Adding hostnames to `allowed_hosts` does not fix this error.